Getting through A2P 10DLC and toll-free registration, and verifying users with OTP (one-time passcodes), are two jobs a developer can take on from Claude Code with the help of a marketplace plugin. The Claude marketplace listing that makes this claim belongs to the Twilio plugin, found at claude.com/marketplace/plugins/twilio-developer-kit.